Priya maintains the infrastructure for a small publishing house that wants Claude to read scanned book covers and PDF manuscripts. Before choosing a model, she needs her Terraform setup to tell her which models accept pictures and which accept PDFs.

The `anthropic_models` data source in the Anthropic Terraform provider (`anthropics/anthropic`, in public beta) returns models as `items`, and each item carries a `capabilities` object. Six of its nested objects share the simplest shape: `async_tools`, `batch`, `citations`, `code_execution`, `image_input` and `pdf_input` each hold one attribute, `supported`. It is a read-only Boolean saying whether the model supports that capability.

Priya reads two paths:

```text
items.capabilities.image_input.supported
items.capabilities.pdf_input.supported
```

The first covers image content blocks and the second covers PDF content blocks. If she later wants Batch API or citation support, `batch` and `citations` work the same way, with nothing nested beyond `supported`.